Formality is one of the tone dimensions in the Brand Voice plugin's enforcement model, and it has three levels. High formality means complete sentences, industry terminology and structured format, used for proposals, RFPs and enterprise comms. Medium formality is clear and professional but conversational, suited to most emails, presentations and blog posts. Low formality uses casual language and contractions and lets personality show through, for social media, internal comms and Slack.